**Find-and-replace on `X-Api-Key`: anything to skip?**

*About to swap `X-Api-Key` for `Authorization` across our request assertions for API version `2026-10-21`. Some services use Foundry. Safe to do in bulk?*

Skip the Foundry ones. Foundry is the exception to the `Authorization: Bearer` change in the Anthropic SDKs, and its key goes out in `X-Api-Key`. Leave the assertions for these alone:

- Python: `AnthropicFoundry`
- TypeScript: `apiKey` in `@anthropic-ai/foundry-sdk`
- C#: `AnthropicFoundryApiKeyCredentials`
- Go: `APIKey` in `foundry.ClientConfig`, or `ANTHROPIC_FOUNDRY_API_KEY`
- Java: `apiKey` on the `FoundryBackend` builder
- PHP: `Anthropic\Foundry\Client`
- Ruby: `Anthropic::FoundryClient`

The standard Claude API clients, the ones that read `ANTHROPIC_API_KEY`, do switch to `Authorization: Bearer <key>`, so update the tests that cover them.